The identity provider at a university's course-scheduling project refuses any redirect address that lacks a port number. The administrator is setting up shell sign-in for developers of the project's self-hosted Claude Managed Agents server, and the form rejects `http://127.0.0.1/callback`, the usual value.

Terminal login, the sign-in that lets developers use the `ant` CLI under their own identity, supports such providers with a fixed port. The administrator registers a redirect URI that includes one, such as `http://127.0.0.1:8123/callback`, on the native ("public") application.

Developers then add the matching flag to the `cma-server-admin login` command. For that URI the flag is `-listen 127.0.0.1:8123`. Port `8123` is only an example, so if the administrator registers a different port, the flag carries that port instead. Adding `-h` to the `login` command lists its other flags.